**Which kind of compaction should I design around for Claude Mythos 5.2 on Amazon Bedrock: on-demand, background or keep-tail?**

None of those three is a safe foundation. Anthropic's docs do not list Claude Mythos 5.2 on Bedrock for on-demand compaction, background compaction or keep-tail compaction, and Claude Fable 5.2 is in the same position.

The confusion usually comes from the platform-level status: compaction is in beta on Amazon Bedrock in general. That status doesn't decide the matter for these two models, which Bedrock serves only on the `bedrock-runtime` endpoint. Build your Bedrock integration so that it keeps working without those compaction modes. The tool runner compaction helper is not listed for these models on Bedrock either, so it can't serve as a substitute.